**`SessionEnd` with the `clear` matcher in Claude Code**

A Claude Code `SessionEnd` hook whose matcher is `clear` fires only for the `clear` reason, which is set when you run `/clear`. Normal exits do not trigger it. `SessionEnd` matchers filter on the reason the session ended. The hook below uses this to delete scratch files:

```json
{
  "hooks": {
    "SessionEnd": [
      {
        "matcher": "clear",
        "hooks": [
          {
            "type": "command",
            "command": "rm -f /tmp/claude-scratch-*.txt"
          }
        ]
      }
    ]
  }
}
```